Replacing a live stack and hiding objects from the documented commands are the two naming mistakes to avoid when you add an MCP tunnel stack on Helm in Claude Enterprise. The first can happen if the new install reuses the name of an existing `mcp-tunnel` install. The second happens if the release name omits `mcp-tunnel`: a release called `tools`, for instance, gets Deployment, Secret, and Job names that begin with `tools-mcp-tunnel`, following the pattern `<release-name>-mcp-tunnel`. A distinct name that still includes the text avoids both, as `mcp-tunnel-3` does.